**Currency, Excel function, filebox and profile tools for Claude**

Currency rates, Excel functions, the filebox, company profile sections and organization users each appear in the names of tools offered to Claude by one finance connector: `get_currency_rates`, `list_xl_functions`, `list_filebox`, `list_company_profile_sections`, `get_company_profile_sections` and `get_org_users`. Two more tools in the same list are `get_connector_status` and `get_workflow_guide`. The connector is Datarails FinanceOS, listed on Claude's plugin marketplace for querying and analyzing a company's consolidated financial data.